**Briefing: adopting the assistant-ui × Claude Managed Agents quickstart**

*What it is.* A spreadsheet analyst in a browser chat, found in `managed-agents/assistant-ui` of the anthropics/claude-quickstarts repository.

*Version floor.* The app runs on Node 22 with Next.js 16 (App Router). `@anthropic-ai/sdk` must be 0.109.0 or later, because that release introduced `event_deltas` and the session event helpers. `@assistant-ui/react` 0.14.27 is the first line to offer the `defineToolkit` / `Tools` API and the approval gate on `useExternalStoreRuntime`. Provisioning with `ant apply` needs the `ant` CLI 2.0 or later, installable with `brew install anthropics/tap/ant`.

*Third-party code.* The copy-in components under `components/` were generated against that assistant-ui line with `npx assistant-ui add ...`. They are MIT-licensed by AgentbaseAI Inc.

*Guided setup.* Claude can drive the installation:

```bash
cd managed-agents/assistant-ui
npm install
claude
```

Asking "walk me through setting this up." leads Claude to read `skill.md`, the project's setup walkthrough, gotchas and debugging notes.

*Where the agent is defined.* `agents/spreadsheet-analyst.md` holds the model and tools in its frontmatter, including `bash` set to `always_ask` and the `show_chart` custom tool, with the system prompt as its prose. `environments/spreadsheet-analyst.yaml` describes the sandbox: cloud, open networking, pandas preinstalled. `ant apply` displays a plan, creates the agent and environment once approved, and stores their IDs in `claude-lock.json` for the app to read.

*Version control.* Every reader of claude-quickstarts makes their own resources, so that repository leaves `claude-lock.json` untracked. For a team's own project, the README's advice is to commit it.